# Comparison: Four Claude Tools That Produce a Deliverable

Claude.ai, Claude Cowork, Claude for Word and Claude Design can each leave you with something to share. They differ in what they make and where they run.

| Tool | What it suits | Where it runs |
|---|---|---|
| Claude.ai | General tasks, research, writing, analysis, file creation | Web, desktop and mobile apps |
| Claude Cowork | Complex, multi-step tasks: research briefs, document creation, file organization, data analysis | Desktop, with web and mobile depending on plan |
| Claude for Word | Drafting, revising and restructuring the open document | Sidebar in Microsoft Word |
| Claude Design | Interactive UI prototypes | Any conversation with Claude, the Artifacts tab, claude.ai/design |

Claude.ai is the general-purpose option. The other three belong to a family of specialized tools that also includes Claude Code, Claude Tag and Claude in Chrome, and Claude for Word is one part of Claude for Microsoft 365.

Check your plan before relying on Claude Cowork away from the desktop. Pro and Max plans include web and mobile. Team plans have them in beta. On Enterprise plans they are in beta as well, and only where an admin has enabled it.

Prefer Claude for Word when the work belongs in a Word file: rough notes that should become a structured draft in your team's template, or a section whose tone or structure needs reworking. It handles comments and tracked changes, and it pulls context from connected sources so claims remain traceable.

Pick Claude Design when the deliverable is an interface. From a description, sketch or screenshot it builds the prototype as an artifact, which you can edit directly, share with teammates or pass to Claude Code to build.